**`mcp-client-2025-11-20` as the migration target for the MCP connector**

`mcp-client-2025-11-20` is the beta header that replaces the deprecated `mcp-client-2025-04-04` in requests using Claude's MCP connector, the Messages API link to remote Model Context Protocol servers. Swapping the header is the first change. The second relocates tool configuration: it leaves the server definition in `mcp_servers` and becomes an MCPToolset object in the `tools` array. A server that had no `tool_configuration`, meaning all tools enabled, gets a toolset with neither `default_config` nor `configs`:

```json
"tools": [
  {
    "type": "mcp_toolset",
    "mcp_server_name": "example-mcp"
  }
]
```